The upgrade finished without errors, yet the pods serving an architecture studio's drawing index show the same age as before. The developer wonders whether his hostname fix for Claude's connection is really finished.

One step remains. When a domain or ID is corrected on a Helm install of a Claude Enterprise MCP tunnel with a setup-issued server certificate, the upgrade doesn't always replace the pods. Once the setup component has passed, he waits until any rollout has ended and this command lists no `Terminating` pod:

```bash
kubectl -n mcp-tunnel get pods -l app.kubernetes.io/component=gateway
```

Then he restarts the pods:

```bash
kubectl -n mcp-tunnel rollout restart deployment/mcp-tunnel
```

A tool call tests the result. If the install has another name, that name replaces `mcp-tunnel`. For a research preview tunnel in claude.ai, the steps apply only on release 3.0.0 or later.